When the Claude Security plugin for Claude Code declines to patch a finding, the user still learns why. They get the reason, the report's original recommendation, any claim that was not made with confidence and, if the verifier reviewed a diff, the diffstat of the rejected attempt. They are told either the number of attempts, none of which passed review by the panel of agents, or, where `confirmed` is false, that review found the finding not exploitable at this revision in the way the report describes. The file carrying this account is the declined unit's `F<n>.md`.